`toolSearchEnabled` is a Claude Desktop managed setting whose behavior when unset changed in v19.56994.1 (2026-12-22). With no value set, tool search and Claude Code's other experimental betas were turned on where the base URL of Amazon Bedrock or Vertex AI is Amazon's or Google's own host. A VPC endpoint is an example of such a host. The change described the unset case, on those two providers, under that base URL condition.